**Our team likes keeping configuration in version control. Can we define a Claude Managed Agents agent as a file instead of writing a setup script, and how would the app find its ID?**

Yes. Define the agent (the persisted config that sessions reference) as a version-controlled file, then sync it with this CLI command:

```
ant apply
```

The command records the agent's ID in `claude-lock.json`. At runtime, each run loads that ID and calls `sessions.create()` to start a session, so agent creation stays out of the runtime path.

This approach fits the mandatory flow of Managed Agents (beta), where the agent is set up once and a session is created on every run. It is an alternative to a guarded setup script that calls `agents.create()` and persists the returned ID itself.